An organization that buys Claude Enterprise online gets the same feature set, at the same price per seat, as one that goes through Anthropic's Sales team. Choosing between the two routes is therefore a question of purchasing, payment, and plan management, not of product capability. For example, the routes have different seat minimums and bill usage on different schedules. Anthropic calls the online route the self-serve Enterprise plan and the route through Sales the sales-assisted Enterprise plan.